**Briefing: BlockchainQuery, a blockchain data plugin for Claude**

BlockchainQuery is a plugin in the Claude marketplace. Its listing describes it as giving Claude real-time access to blockchain data across 60+ networks. The requests travel through Pocket Network's decentralized RPC gateway. RPC stands for remote procedure call, and the gateway is the route by which Claude's queries reach the networks.

*Who provides it.* The Pocket Network Foundation offers BlockchainQuery as a free public good. Using it takes no API keys and no authentication.

*What it can look up.* With the plugin added, Claude can query eight kinds of data: balances, transactions, blocks, smart contracts, token metadata, staking positions, governance proposals and domain resolution.

*Where it reaches.* The supported networks fall under six protocols. The EVM (Ethereum Virtual Machine) family covers Ethereum, Arbitrum, Base, Polygon, Optimism and 35+ more. The Cosmos family covers Osmosis, Pocket, Akash and 10+ more. Solana, Sui, Near and Tron are the other four protocols, and the listing names them without a list of member networks.

In one sentence, the listing sums up the offer as "Free blockchain data access across 60+ networks," with live lookups "powered by Pocket Network's decentralized RPC infrastructure."